Two colleagues at a hotel group compare screens. Both want to switch on automated retrieval of the company's Claude activity. Marta, an Owner in their Claude Enterprise organization, opens Organization settings > API but finds no switch. Devon, an Admin, can't locate that page anywhere. They assume something is broken.

Nothing is wrong; this is how roles work for the Claude Compliance API, the interface for programmatically pulling activity feed events, chat data, and file content. Owners can view the Organization settings > API page, but the Compliance API toggle is hidden from them because only the Primary Owner can turn the API on or off. Admins don't see the page at all. Their next step is to ask the Primary Owner. Marta can still create keys limited to her own organization there with "+Create key" under Keys.